`cma-sandboxes` is a Helm chart that Anthropic publishes, along with its images, for Claude Managed Agents (beta). It runs one self-hosted sandbox per session on a Kubernetes cluster that you own, whether on Google Kubernetes Engine (GKE), Amazon EKS or another cluster. The chart includes a dispatcher, the component that polls the environment's work queue and assigns every session a pod of its own.